An insurance software team serves its claims-lookup MCP server over HTTPS, with a certificate signed by the company's own certificate authority (CA). They want to add it to their Claude Enterprise MCP tunnel and need the proxy to trust that certificate.

A route with an `https://` internal URL needs one of two proxy settings, chosen by where the CA comes from:

- **A public CA, or one added to the proxy's image:** set `upstream.tls.include_system_cas` to `true`.
- **Any other private CA:** set `upstream.tls.ca_file` to a bundle that holds this CA, mounted in the proxy's container.

The team's CA is private and isn't in the image, so they use `upstream.tls.ca_file`. A bundle already exists for another server. They add the new CA to it and keep every CA already there, because all routes share the proxy settings.